At a retail chain, administrator Mei keeps a wiki page listing which Claude add-ons the merchandising team should install and which are meant only for store operations. People rarely read it, and it is out of date whenever someone changes teams.

The plugin marketplace controls for Claude Cowork replace the wiki page. Plugins are bundles of skills, connectors and subagents, offered through an organization's private marketplace, and admins govern that marketplace in-product. Mei can curate which plugins appear in it, configure distribution policies and pre-approve plugins. Group-level overrides let her control availability per team, so merchandising and store operations can have different plugins available.

These controls work with SCIM groups. If the chain already provisions its groups to Claude through SCIM, Mei can apply the overrides to those groups.